A lab manager wants her team's research agent to stay available beyond a one-hour presentation. She asks who will notice if it stops responding overnight.

For the Modal deployment in Anthropic's claude-cookbooks repository, noticing is her job. Modal does not probe the agent's `/health` endpoint itself. It keeps the sandbox running until the `timeout=` passed to `Sandbox.create` expires, so a dead server leaves requests failing until then.

For anything longer-lived than a demo, the cookbook's Modal hosting guide advises two steps. First, she points her own monitoring at `/health`. Second, she recreates the sandbox when that endpoint stops answering. A healthy server responds like this:

```
GET  /health
     → 200 {"status": "ok"}
```

Because `/health` is the only open endpoint, her monitor does not need the bearer token.